Gareth translates product manuals and has finished a terminology skill on Claude.ai. He has heard there is an automated way to tune the skill's summary so Claude picks it up at the right moments, and he asks to run it in his chat.

That feature is description optimization, part of the skill-creator skill in Anthropic's anthropics/claude-plugins-official repository. It tests the description field in SKILL.md against should-trigger and should-not-trigger queries and proposes better wording. It requires the `claude` CLI tool, specifically `claude -p`, which the skill's Claude.ai instructions describe as only available in Claude Code. Claude is therefore told to skip description optimization on Claude.ai.

Gareth can still draft, test, review, improve and package his skill there. Separately, the skill says description optimization should work in Cowork, since it uses `claude -p` via subprocess.